Design language in a prompt changes how Claude styles the documents it creates. Without design cues, Claude opts for default styling. With specific prompting, it can apply unique typography, color and formatting choices. Claude Academy's literature review prompt, which asks for a research roadmap as a Word document, uses such language throughout, with phrases like "beautifully designed", "premium research tool" and "clear visual hierarchy".